A marketing coordinator has worked out a clear proposal for a campaign landing-page tool. She has never used Git, so she emails her text to a developer friend and waits for him to add it to the repository.

That workaround is unnecessary in Anthropic's AI-native SDLC playbook. Her proposal takes the form of intent.md, a Markdown proto-spec written with Claude, and it belongs in the shared, version-controlled repository that holds intent. Contributors without Git experience do not have to use Git directly. A connector to the version-control system, such as GitHub, lets Claude commit Markdown files on their behalf from claude.ai or Cowork.

One condition applies: the repository must already exist. A technical team member sets it up and decides who can write to it. After that, the coordinator finishes her intent.md in claude.ai or Cowork and has Claude commit it through the connector.